**Question: I finally have real Anthropic credentials. What's the end-to-end check for the copilot-kit-ag-ui finance assistant?**

The Claude Code skill `verify`, part of the copilot-kit-ag-ui demo in Anthropic's claude-quickstarts repository, lays out a short sequence for Claude to follow. Provision once, then start the dev servers:

```sh
ant apply agents environments
npm run dev
```

Next, open http://localhost:5173 and send a prompt that triggers a visual tool, one of the tools that draw a chart in the chat. The skill's example is "show me a growth projection for $500/month at 7%". The final step is to confirm that the chart renders inline in the conversation. The `ant apply agents environments` command is needed only the first time.